**Worked example: checking a Zoom Team Chat alert card**

Suppose a Zoom Team Chat chatbot posts this card when a database connection fails. It can be checked against the limits and advice in the message card reference of the partner-built Zoom plugin's team-chat skill (`anthropics/knowledge-work-plugins`).

```javascript
{
  "content": {
    "body": [
      {
        "type": "section",
        "sidebar_color": "#ef4444",
        "sections": [
          { "type": "message", "text": "Database connection failed" }
        ]
      },
      {
        "type": "fields",
        "items": [
          { "key": "Service", "value": "api-prod" },
          { "key": "Error", "value": "Connection timeout" }
        ]
      },
      {
        "type": "actions",
        "items": [
          { "text": "View Logs", "value": "logs", "style": "Primary" },
          { "text": "Acknowledge", "value": "ack", "style": "Default" }
        ]
      }
    ]
  }
}
```

**Color.** A `section` groups components beside an optional colored sidebar. Here the sidebar is `#ef4444`, the red that the reference reserves for errors or destructive actions. A success notice would take green `#10b981`, a warning orange `#f59e0b`, and an informational card blue `#3b82f6`. The reference advises against colors picked at random with no meaning.

**Message text.** The one-line message is nowhere near the ceiling of 4,096 characters.

**Fields.** Each key and each value may be up to 256 characters. The reference also asks for concise keys and informative values, in the manner of `{ "key": "Status", "value": "Active" }` and unlike "The current status of the request". "Service" and "Error" are single-word keys of that kind.

**Buttons.** The card has two, within the maximum of 5 per message, and both labels are shorter than the 40 characters allowed for button text.

**Dropdowns.** This card has no select menu. If one were added, it could list up to 100 options.